**We use Claude through AWS today and may add Google Cloud later. Will self-hosted sandboxes for Claude Managed Agents work on both?**

Yes, in beta. Self-hosted sandboxes are offered on three platforms: the Claude API, Claude Platform on AWS, and Claude Models on Google Cloud (Anthropic managed). The beta header is `managed-agents-2026-04-01`. Plan extra engineering time for the Google Cloud option, where you write your own worker, which calls the Environments Work endpoints. On a cloud platform the worker also authenticates with that platform's credentials instead of the environment service key (`ANTHROPIC_ENVIRONMENT_KEY`), and tool calls should run where they can't reach those credentials or the cloud metadata server.